**Anthropic PHP SDK 0.41.0: budgets, advisor, location and skills**

Version 0.41.0 of the Anthropic PHP SDK, released on 2026-08-06, added support for four things in one entry: session budgets, the advisor tool, pinned inference location, and skills auto-loading from GitHub. The advisor tool had an earlier appearance in the SDK, since version 0.13.0 (2026-04-09) had first added it as a beta.